SEC filings such as S-4s, 8-Ks and proxy statements, together with press releases, investor presentations and M&A databases like CapIQ, FactSet and Bloomberg, supply the details of past acquisitions. An analyst uses them to record when each deal was announced and closed, its price and whether it was paid in cash, stock or a mix, the acquired company's financials at that time, the strategic rationale and synergies, and the control premium over the prior share price. This is the transaction-details step of precedent transactions analysis in `valuation-methodologies.md`, from the initiating-coverage skill of Anthropic's equity-research plugin (anthropics/financial-services).